**Six ways a prompt goes wrong**

A vague core prompt cannot be rescued by advanced techniques, and leaving things ambiguous gives the AI room to misinterpret. Those correspond to two pitfalls: neglecting the basics and expecting mind reading. Four more complete the set: over-engineering a prompt, applying every technique at once, skipping iteration, and leaning on outdated methods such as XML tags for structure and heavy role prompting, which are described as less necessary with modern models. All six come from Anthropic's guide "Best practices for prompt engineering for 2026," dated November 10, 2025.